# On-call runbook: error events on the stream of a session with async tools

Use this runbook for a Claude Managed Agents session (beta, header `managed-agents-2026-04-01`) that was created with async tools and is now reporting errors. While a session runs, these errors arrive as events on the session's stream.

**1. The status is still `running` after a `session.error` event.**
Treat this as normal if the agent has open scripts, meaning scripts that have not ended. Many errors halt the agent without ending its scripts. Interrupting the agent is what ends them.

**2. The error type is `model_request_failed_error`.**
The type alone doesn't identify the cause, since other failed model requests share it. Async tools add two causes to check:

- *The Messages API refuses async tools*, either for the thread's model or for the whole organization. First interrupt the agent so that its open scripts end. Then create a new session without async tools. If the model is the cause, a new session with a supported model is the other option.
- *The workspace doesn't allow the session's inference geography.* Don't search the error text for a geography name, because the message doesn't include one. Allow the geography in the workspace again, and then send a message to the session.

**3. A call shows an error result that the application never sent.**
The server closes calls in some situations, an interrupt being one, so such results can follow from steps 1 and 2. A call that was denied also gets an error result, as does a built-in or MCP call that fails. If the application is still doing work for such a call and that work must not continue, stop it in the application's own code.